creative-and-digital-proposals is one of the six components in the Proposal & eSign Proposals plugin that Automations.app offers through the Claude marketplace. It writes client proposals for digital services. The listing names design, UX, web builds, IT, cybersecurity, CRM and software as the areas it covers, along with other digital services.